# Review notes on an offboarding plan for a Claude Enterprise organization

An administrator drafted three assumptions about removing members from a Claude organization. The corrections apply to both the Team and Enterprise plans.

**Draft line 1: "Projects belong to the organization, so the team keeps access to all of them."**

This is too broad. After a user is removed, each project's visibility settings determine whether remaining members can still access it. A project with private visibility is closed to other members of the organization once the team member is off the account.

**Draft line 2: "We can sort out private projects after the removal."**

Move this step earlier and assign it to the departing member. Someone who wants to pass on work in a private project needs to adjust its permissions in one of two ways: allow everyone in the organization to edit it, or invite specific users and grant them "Can edit" permissions.

**Draft line 3: "If we miss something, we re-add the person and everything comes back."**

Re-adding is only a partial undo. When a removed member rejoins the same organization with the same email address, previous chats return. Previous projects do not, nor do the chats associated with those projects, and private projects that the member created are among those that stay unrestored.

**Suggested order:** review the visibility of each project, have the member change permissions on any private project worth keeping, and then remove the member.